**Q: I retype the same long shell commands after `!` in Claude Code all day. Any autocomplete?**

Yes. The `!` prefix is Claude Code's bash mode, and version 2.1.14, released January 20, 2026, added history-based autocomplete to it.

Using it takes three steps:

1. Enter bash mode with `!`.
2. Type a partial command.
3. Press Tab to complete it.

The completions come from your bash command history, which is why the feature suits repeated commands: type the start of something you have already run, and Tab fills in the rest. If pressing Tab does nothing in bash mode, run `claude --version` and confirm that you have 2.1.14 or a later release.